# Questions and Answers: Events, Resources and Status in Managed Agents Deployments

These questions concern three types in the beta Deployments API, which is part of the Claude API.

**What is a deployment's initial event?**
It is an event that a session receives immediately after the session is created. The type is `BetaManagedAgentsDeploymentInitialEvent`, and its params type is `BetaManagedAgentsDeploymentInitialEventParams`.

**Which events can serve as an initial event?**
Three are supported, and the list is identical for both types: `user.message`, `user.define_outcome` and `system.message`.

**What kinds of resource can be configured for a session?**
`BetaManagedAgentsSessionResourceConfig`, the type for a configured session resource, is a union of three variants. `BetaManagedAgentsGitHubRepositoryResourceConfig` covers a GitHub repository, `BetaManagedAgentsFileResourceConfig` covers a file, and `BetaManagedAgentsMemoryStoreResourceConfig` covers a memory store.

**Does the resource config repeat everything that was supplied?**
No. It echoes the input, but write-only credentials are omitted from the echo.

**Which lifecycle statuses can a deployment have?**
`BetaManagedAgentsDeploymentStatus` is the lifecycle status of a deployment, and it takes one of two string values, `"active"` or `"paused"`.

**Do these three types describe the same thing?**
They do not. The status describes the deployment itself. The other two relate to sessions: the initial event is what a session is sent right after creation, and the resource config describes a repository, file or memory store configured as a session resource.